**Q: I assumed Anthropic's idle webhook for Managed Agents would contain the agent's answer, so I could forward it straight to Linear. Is that how it works?**

It isn't. The `session.status_idled` payload is deliberately thin: just `{type, id}`. Your handler always follows up with two calls, one for the session's metadata and one for its output:

```
sessions.retrieve(id)
sessions.events.list(id)
```

The setup guide for the Linear × Claude Managed Agents quickstart calls the webhook "a doorbell, not a delivery." The signal is pushed to you, and you pull the data yourself. According to the guide, this split keeps retries cheap and means the data is never stale.